A developer adapting a bank's reporting workflow wants to find where the detailed procedures, table layouts and headline examples live. The earnings-analysis skill in the earnings-reviewer plugin of Anthropic's financial-services repository points to three reference files, each with its own job.

The first, references/workflow.md, holds detailed Phase 1-5 instructions with step-by-step procedures for data collection, analysis, chart generation and report creation. The second, references/report-structure.md, contains complete page-by-page templates, table formats and formatting requirements for the DOCX report. The third, references/best-practices.md, gives examples of good and bad headlines, tips for success, common mistakes to avoid and a comprehensive quality checklist. For procedures the developer opens workflow.md, for table layouts report-structure.md, and for headline examples best-practices.md.